**No need to copy the logs out in a hurry**

After each nightly job, a chess-training site's developer scrambles to copy the agent's conversation into his own database, assuming it vanishes once the annotated games are delivered. The job uses workflow runs in Claude Managed Agents (beta, header `managed-agents-2026-04-01`), in which a program written by the agent runs many agents and merges their output.

The conversation does not vanish. Sessions are stateful resources, and their transcripts persist until you delete them. He can drop the hurried copying and instead decide when to delete old transcripts himself. Workflow runs are also not eligible for zero data retention (ZDR). The one exception is self-hosted Managed Agents under Legacy ZDR.